**We're already halfway through a Claude Enterprise pilot. Isn't the Claude Academy deployment course only for people who haven't started yet?**

It covers your situation too. "Deploying Claude Enterprise with Confidence" is for people who lead or assist with their company's Claude Enterprise rollout and will keep it running, and it names three starting points: before provisioning, mid-pilot, or rebuilding. A team partway through a pilot falls squarely in the intended audience. Each decision lesson includes a step called "if you change this later," and the course teaches you to weigh what it costs to change your mind on each of its five decisions: Structure & Identity, Access, Governance, Spend, and Visibility.